A sales vice president is consulted on a possible acquisition and asks what kind of buyers the target has, how they pay and where they are. Little hard data on the target's customers has turned up.

The customer analysis in the Corp Dev (corporate development) tear sheet covers those questions. The tear-sheet skill in the S&P Global plugin, part of Anthropic's financial-services repository, lists four topics for this short qualitative paragraph:

- Customer concentration
- Customer type: enterprise, SMB (small and medium business) or consumer
- Contract structure, if known: subscription, transactional or license
- Geographic mix

When data is sparse, the skill tells Claude to write what can be inferred from the business description and the company's relationships. Parts of the paragraph may therefore be inference. The plugin's README also says that outputs are not guaranteed to be correct and should always be verified.